How much request code you rewrite when leaving Claude Models on Google Cloud (Google managed) depends on how you send requests. With cURL, three parts change: the URL, the headers, and the body. With an SDK, once the new client is imported and created, the existing Messages API calls remain untouched apart from model IDs and features. That is the scope of the edit for a migration to Claude Models on Google Cloud (Anthropic managed).